**Null bytes in an environment variable's value**

Null bytes (`\0`) inside the value of an environment variable cause an error in Claude Code. Cleaning the value is the first part of the fix, and restarting Claude Code afterward is the second. To learn which variable needs cleaning, read its name from the message, which has the form `Environment variable <name> contains null bytes`.